Processing a raw screen share frame takes its dimensions and its pixel planes. In the Zoom Meeting SDK for Windows, `GetYBuffer()`, `GetUBuffer()` and `GetVBuffer()` return the luminance plane and the two chrominance planes, each typed `char*`, while `GetStreamWidth()` and `GetStreamHeight()` give the width and height. All five methods belong to `YUVRawDataI420`. A pointer to that object is passed each time a share frame is received, through the renderer delegate callback the Zoom plugin's example implements:

```cpp
void ZoomSDKShareRendererDelegate::onRawDataFrameReceived(YUVRawDataI420* data) {
```